**Q: If I drop a command file in `~/.claude/commands/`, I'll have it in every project I open with Claude Code, correct?**

Correct. The command-development skill in Anthropic's plugin-dev plugin calls these personal commands. They are slash commands, meaning Markdown files containing a prompt that Claude executes when invoked, and they are stored in `~/.claude/commands/`. Their scope is all projects. In `/help`, a personal command appears with the label "(user)". The skill suggests them for personal workflows and cross-project utilities. They differ from project commands, which are kept in `.claude/commands/`, are available only in one specific project, and are labeled "(project)".